**Where the model picker's labels come from**

The labels in the model picker of Claude Desktop on third-party (3P) come from a signed model catalog, which the app requests from Anthropic by default. Administrators have two ways to stop that request in managed configuration. They can host a mirror within their own network and point `modelCatalogUrl` at it, or they can give `modelCatalogEnabled` the value `false`. Organizations on the Enterprise Admin Console have neither option, because the console lacks both keys.